Kwame's Python agent finished editing his research notebooks an hour ago and its client is closed. He has now spotted a bad change and wants an earlier version back.

File checkpointing in the Python Claude Agent SDK allows a rewind after the stream completes, provided the first run captured two things: checkpoint UUIDs (from prompts that started a turn) and the `session_id` from the `ResultMessage`.

```python
if isinstance(message, ResultMessage) and not session_id:
    session_id = message.session_id
```

He then opens a new client that resumes the session with checkpointing enabled again. An empty prompt opens the connection, and the rewind happens inside the response loop:

```python
target = checkpoints[0]  # Pick any checkpoint
async with ClaudeSDKClient(
    ClaudeAgentOptions(enable_file_checkpointing=True, resume=session_id)
) as client:
    await client.query("")  # Empty prompt to open the connection
    async for message in client.receive_response():
        await client.rewind_files(target.id)
        break
```

`checkpoints` is his stored list, and each `id` is a checkpoint UUID.